**Q: Our Claude Enterprise MCP tunnel uses a server certificate from our own CA. It gets renewed automatically, right?**

No. When an MCP tunnel in Claude Enterprise runs on your own certificates, meaning you issued the TLS server certificate from your own certificate authority (CA), no job renews it. Once the certificate expires, requests through the tunnel fail. You have to track the expiry date and renew the certificate yourself before that date arrives.

The task is different if the tunnel's setup component issues the server certificate. In that arrangement your job is to check that renewal runs. Find out which of the two arrangements your install uses before you assume that something else is handling expiry.